Months ago, a developer on a language-learning flashcard site added `credentials` to the Claude API client and left the old `apiKey` beside it. Nothing complained under the TypeScript SDK v0, which sent the key and ignored `credentials`. After upgrading `@anthropic-ai/sdk` to 1.0.0, the same line throws a `TypeError`.

The TypeScript SDK v1, which uses API version `2026-10-21`, gives a client one credential, chosen from `apiKey`, `authToken`, `credentials`, `config` or `profile`. Supplying two or more in `new Anthropic()`, or in one `withOptions()` call, throws. Values of `null` and `undefined` are not counted.

The developer had meant to use `credentials` all along, so the key is removed:

```typescript
// Before: sent the API key and ignored `credentials`
const client = new Anthropic({ apiKey, credentials });

// After: the previous line throws a TypeError
const client = new Anthropic({ credentials });
```